Forty headlines sit in a spreadsheet, and a brand designer has to place each one on the same image. He wonders whether anyone has found a way to avoid doing it one frame at a time.

Austin Lau, a growth marketer at Anthropic, built a Figma plugin with Claude Code for this kind of job, as described in Anthropic's January 2026 article. Using it takes three steps. He specifies the frame of the creative, pastes all the headline copy variations just once from a Google Sheet, and clicks a button. That single click generates dozens of ad variants. In Lau's words, "with the click of a button, the Figma plugin will create all the different permutations for that single image." The one paste replaces the repeated copying and switching between Figma and Google Docs that variations used to require.